Foundry direct, the connection path on which the Claude for M365 add-in calls an organization's Microsoft Foundry resource itself, requires `<resource>.services.ai.azure.com` on the network allowlist. This is the Foundry inference endpoint, with `<resource>` replaced by the resource name. `azure_base_url` changes the requirement: it points to the organization's own gateway or proxy, whose URL must be allowed instead, and connections made while it is set do not call `<resource>.services.ai.azure.com`.